**We're an AWS shop. Does API version `2026-10-21` have a model restriction on AWS or not? I've seen both claims.**

Both can be right, because two AWS routes are involved. Claude API version `2026-10-21` was released on Claude Platform on AWS with no model condition listed. Amazon Bedrock is the one with a condition: the version became available there for Claude 4.7 and later models, and for earlier Claude models on Bedrock you keep the API version that you use today.

Outside AWS, the same version was released on the Claude API, Microsoft Foundry, Claude Models on Google Cloud (Anthropic managed), and Claude Models on Google Cloud (Google managed). Check which of the two AWS products each workload calls, and for Bedrock, which model.